Hannah's team at a pet-sitting startup has agreed on how planning, bug handling and reporting should work. The plan exists on paper, but every Monday she is still the one sending invitations and gathering numbers.

Once product management process design is done, Anthropic's Founder's Playbook for building an AI-native startup advises Launch stage founders to use Claude Cowork to build and run the operational layer, the recurring work that carries the processes out. The playbook lists four duties: scheduling sprint ceremonies (the meetings of each work cycle), routing incoming bug reports to the right place, compiling weekly metrics from connected data sources, and maintaining the feedback loop that keeps user signals flowing into product decisions.

This serves one of the playbook's conditions for leaving the Launch stage: the founder is no longer the person personally handling support, triage, sprint planning or reporting.